A website builder for small restaurants lets Claude update menu pages, and the developer's prototype opens whatever file location it is handed. The text editor tool (`str_replace_based_edit_tool`) in the Claude API is the right feature for these edits, but it has access to the local filesystem, so the application running it needs security measures.

Three of them apply directly to this prototype. The code should validate each `path` to prevent directory traversal, where a path climbs out of the intended folder. It should implement permissions checks on file operations. It should also handle errors gracefully, returning a `tool_result` block, the outcome sent back to Claude, that describes the failure:

```json
{
  "type": "tool_result",
  "tool_use_id": "toolu_01A09q90qw90lq917835lq9",
  "content": "Error: File not found",
  "is_error": true
}
```

These protections live in the developer's code, because this client-side tool runs in the developer's environment.